Tidying an admin script at a recipe app, a developer notices the word "monthly" written two ways, once in brackets and once bare. She is tempted to hoist it into one shared constant and pass it to both the lookup and the update of a colleague's Claude ceiling.

The two forms are both correct. In the Python SDK, the beta methods of the Spend Limits API (Claude Enterprise organizations only) give `period` a different shape for each call. `effective.list` reads the limits that apply to members and takes `period` as a list filter. `set` writes one member's cap and takes a single string.

```python
client = anthropic.Anthropic()

client.beta.organization.spend_limits.effective.list(
    user_ids=["user_01AbCdEfGh"], period=["monthly"]
)

client.beta.organization.spend_limits.set(
    scope={"type": "user", "user_id": "user_01AbCdEfGh"},
    amount="500000",
    period="monthly",
)
```

A shared constant works if it holds the string and the read call wraps it in brackets. The Enterprise Admin API key needs `read:spend_limits` for the first call and `write:spend_limits` for the second.